Claude Cowork is now just "Claude," Anthropic says, so users don't have to choose where to get work done. The update is available in Claude for Government, Anthropic's FedRAMP High authorized product for U.S. federal, state and local government agencies and for organizations that support government work, such as government contractors.